**Q: I'm planning the rollout of Claude Mythos 5.2 as the executor in our advisor tool setup. Executor first and advisor later, or both together?**

Both together, and only in new conversations. With the advisor tool (beta), moving the executor to Claude Mythos 5.2 or Claude Fable 5.2 means setting `model` in the advisor tool definition to `claude-fable-5-2` or `claude-mythos-5-2` in that same change.

Existing conversations are the risk because the advisor's `model` lives in `tools`. The API's prefix check tests whether anything before a thinking block, `tools` included, has changed since the model produced it. Sending earlier thinking blocks back after the edit fails that check with a 400 error. The exception is a beta setting: send the `thinking-binding-controls-2026-08-01` header and set `thinking.block_binding.prefix_mismatch_behavior` to `"drop_block"`. Use that as a stopgap, since dropping blocks can raise output tokens.